**We pinned our SDK version months ago. Does that matter for project spend reports?**

*Our build locks the Anthropic SDK, and I'd rather not bump it. The project tag report returns odd rows, and I'm about to start reading logs.*

Look at the pinned version before the logs. In the Usage and Cost Analytics API, reports by project and project tag are a beta feature, and their beta header is `analytics-usage-cost-2026-08-24`. If you call these reports through an SDK or the `ant` CLI, the first troubleshooting step is to make sure that you have the latest version. That order applies to `400` errors as well as to rows that look wrong. Once you're current, rerun the request and investigate whatever remains.